A ferry operator asks its software vendor a blunt question: will the timetable chatbot on the terminal kiosks still have its model through next spring? The chatbot runs on Claude Opus 4.8, and the vendor's developer needs real dates for the roadmap.

Three lifecycle details answer it. Claude Opus 4.8 was released on May 28, 2026. Its status is "Active (legacy)": the model is still available, while Claude Opus 5.6 is now the current Opus model. Its retirement is set at not sooner than May 28, 2027.

That last date is the earliest possible retirement and not a scheduled shutdown day. The developer can tell the operator that Claude Opus 4.8 won't be retired before May 28, 2027, and can plan an evaluation of Claude Opus 5.6 ahead of that point.